Because the target standard already appears verbatim in the plan's header, full standard text is never pasted into the overview of a differentiated math lesson. In 3 sentences or fewer, that paragraph states the approach and cites the prerequisite and forward standards by code and brief gist. When the state is known and the Learning Commons Knowledge Graph holds its standard, that standard is the first choice, ahead of a footnoted CCSS proxy or a concept-level fallback. Every tier keeps the original lesson's learning objective. These rules shape the teacher plan in the `k12-lesson-differentiation` skill's math reference, in anthropics/k12-teacher-skills.